Claude Platform on AWS is a way to build with Claude that gives access to the full Anthropic API while AWS handles billing and sign-in. Anthropic describes it as built for teams that want frontier developer features from day one. It is one of the four paths to running Claude on AWS presented in Anthropic's webinar "Enterprise Transformation with Claude on AWS: Paths to Production".